**Three checkpoints in an interactive slash command, compared**

A Claude Code slash command that gathers input with the AskUserQuestion tool can stop to check its work at several points. The interactive-commands reference of the plugin-dev command-development skill (anthropics/claude-plugins-official) describes three such checks.

| Checkpoint | What it examines | What follows |
|---|---|---|
| Error handling | Whether answers arrived and look correct | Process them, or report the problem and exit |
| Validation Loop | Dependencies, compatibility, conflicts | On failure: Fix, Override or Cancel |
| Final review | The complete configuration | Yes, No or Modify |

Error handling applies right after an AskUserQuestion call. If the answers are empty or invalid, the command says that something went wrong gathering responses, asks the user to try again or provide configuration manually, shows an alternative approach and exits. Answers that look correct are processed as expected.

The Validation Loop, whose example frontmatter is `allowed-tools: AskUserQuestion, Bash`, tests the collected settings: whether required dependencies are available, whether settings are compatible and whether any conflicts are detected. When validation fails, the command shows the errors and asks:

```markdown
Question: "Configuration has issues. What would you like to do?"
Header: "Next step"
Options:
  - Fix (Adjust settings to resolve issues)
  - Override (Proceed despite warnings)
  - Cancel (Abort setup)
```

It then retries, proceeds or exits, depending on the choice.

The final review is the last phase of the Build Configuration Incrementally pattern. There the command presents the full configuration and leaves the judgment to the user by asking "Is this configuration correct?" Yes saves and applies it, No starts over, and Modify edits specific settings.